**Q: Do I have to parse the order number out of the customer's message myself before Claude can cancel anything?**

The Claude Cookbook recipe "Creating a customer service agent with client-side tools" (April 3, 2024; `anthropic` Python SDK, model set to `claude-opus-5-5`) does no such parsing. It passes Claude the raw message along with three tool definitions, one of which is `cancel_order` with this input schema:

```python
"input_schema": {
    "type": "object",
    "properties": {
        "order_id": {
            "type": "string",
            "description": "The unique identifier for the order to be cancelled.",
        }
    },
    "required": ["order_id"],
}
```

In the recipe's sample run, the user wrote "Please cancel order O1 for me." Claude picked `cancel_order` over the customer and order lookup tools, took the value for the required `order_id` parameter from the sentence, and produced the input `{"order_id": "O1"}`. The Python code then ran the cancellation function with that value.